**Q: When I ask `/litigation-legal:customize` to change something, does it overwrite my config straight away?**

Not before you confirm. The customize skill in the litigation-legal plugin of Anthropic's claude-for-legal repository gives Claude a fixed order for each change: show the current value, ask for the new value, explain what changes downstream, confirm, and then write it to the config. The downstream explanation tells you how other parts of the plugin are affected before anything is saved. One of the skill's guardrails also limits the scope: "One change at a time. Don't re-ask the whole interview." When the change is written, the skill closes by asking whether there is anything else.